**Q: Surely a basic science project has to be both broadly general and teach us a great deal before it counts as high impact? Is that how the bio-research plugin scores things?**

No. The Optimization Function Selection skill in Anthropic's bio-research plugin uses ribosome stalling as its basic science example, and it shows that one strong axis is enough. The skill scores the work HIGH on generality, the X-axis, because translation is universal. It scores the work only MEDIUM on learning, the Y-axis, because the finding is the mechanism of one quality control system. Its conclusion is that a high score on generality alone yields substantial impact. The framing it suggests for communicating the result is "Updates our understanding of translation quality control."